Model upgrades on Claude Platform need testing, because Anthropic's results were favorable but not uniform. The upgrades it tested cost up to 40% less on typical workloads and up to 87% less per solved task on a coding benchmark, with neutral latency. SWE-bench Pro and Terminal-Bench 3 showed no quality loss, and most upgrades gained. The exceptions: two upgrades cost more in some tests, and Claude Fable 5.2 scored lower on one research benchmark.